The finance systems lead at a manufacturer is planning a reporting project. Ledger data sits in Oracle Fusion, budgets live in a planning application, an older cube holds historical figures, and events arrive on a stream. He wants Claude Code's help pulling all of it into Spark on Oracle AI Data Platform Workbench and asks which sources are covered. The Oracle AI Data Platform Workbench Spark Connectors plugin for Claude Code lists, in addition to the Autonomous Database family, these sources: ExaCS, Fusion ERP REST, Fusion BICC, EPM Cloud Planning, Essbase 21c, OCI Streaming (Kafka), OCI Object Storage and Apache Iceberg. Fusion appears twice in that list, as ERP REST and as BICC. His planning data matches the list if it is in EPM Cloud Planning, his cube if it runs Essbase 21c, and his stream if it uses OCI Streaming.